A localization engineer, Amara, has a Claude Code skill that searches the codebase for untranslated strings and feeds the results to Claude. Her search exits with code 1 when nothing turns up, and she worries that a clean codebase will break the skill.

The commands in question are injected commands: shell commands written as `` !`<command>` `` that run before Claude receives the skill. Under the default `bash` shell, Claude Code counts any non-zero exit code as a failure, and a failure aborts the whole invocation. There is one carveout. Exit code 1 from search and comparison commands is treated as a normal result, and their output is injected as usual.

If Amara's command is among those covered, an empty result exiting 1 is fine. The exception stops at 1: an exit code of 2 or higher fails even for search and comparison commands.